A wedding photographer's studio has an agent that sorts thousands of shots into albums, renaming and tagging files through tools. To keep the studio informed, the developer's loop on Claude Opus 4.6 counts tool calls and demands a status line after every third one.

On Claude Opus 5.6 that counter should be retired. The model writes its own progress updates during long agentic tasks, meaning jobs in which it works through many steps with tools. For code built on Claude Opus 4.6, 4.5 or 4.1 that forces status messages on a schedule, the replacement is to prompt for progress updates.

The developer deletes the counter and describes the desired updates in the prompt:

```text
Give a short progress update when you finish an album, and mention any photos you couldn't place.
```